**Q: I wrote my own system prompt string for my Agent SDK app. Can I still use `excludeDynamicSections` to improve caching?**

It won't do anything there. The Claude Agent SDK honors `excludeDynamicSections` (`exclude_dynamic_sections` in Python) only on the preset object form of the system prompt, and it ignores the option when you pass a custom prompt in place of the `claude_code` preset. The TypeScript form that works is:

```typescript
systemPrompt: {
  type: "preset",
  preset: "claude_code",
  excludeDynamicSections: true
}
```

For a custom prompt, the TypeScript SDK has a separate mechanism: pass an array of strings with the `SYSTEM_PROMPT_DYNAMIC_BOUNDARY` marker between the static part and the per-request part. That array form has its own version conditions on some platforms and isn't available in the Python SDK.